# Decision guide: which Anthropic C# SDK version does an admin tool need?

A tool that administers an organization through the Anthropic C# SDK should target the release that added the newest feature it uses. Find each need below and take the highest version.

| Need | Added in |
|---|---|
| Claude Tag endpoints (Claude Enterprise organizations) | 13.3.0 (2026-10-23) |
| Generally available (GA) methods for analytics, spend limits and RBAC (role-based access control) | 13.4.0 (2026-11-02) |
| `user_profile_id` on External Keys and Workspaces | 13.4.0 |
| Session error types `tool_use_limit_reached_error` and `compaction_limit_reached_error` | 13.4.0 |
| Signing organization members out everywhere | 13.6.0 (2026-11-05) |
| Error codes for ramp limit errors and External Key validation failures | 13.6.0 |
| `sandbox_egress_restricted` on Admin API write methods | 13.7.0 (2026-11-09) |
| `reply_mode` in Claude Tag Slack channel settings; Claude Tag metrics in the analytics summaries and users reports | 13.8.0 (2026-11-10) |
| Update Bundle, which sets a Claude Tag Bundle's instructions; instructions returned on Bundle | 13.9.0 (2026-11-16) |
| Claude Code managed settings in the Admin API; `sandbox_egress_restricted` on plugin methods | 13.11.0 (2026-11-19) |
| External Storage in the Admin API (beta), with failure and recovery webhook events | 13.13.0 (2026-11-23) |
| Google-managed data controls for Google Cloud projects and for user profiles | 13.14.0 (2026-11-24) |
| Compliance review cases, notices and items | 13.14.0 |

Suppose a script edits a Bundle's instructions and signs members out. Signing out arrived in 13.6.0 and Update Bundle in 13.9.0, so the target is 13.9.0. If the script later manages Claude Code settings, the target becomes 13.11.0. Adding External Storage raises it to 13.13.0 and means depending on a feature that shipped in the Admin API beta.